**Starting Claude Code without command execution or web fetching**

To run a session that cannot execute commands or code through built-in tools, cannot fetch web pages, and keeps its file tools within the working directory, Claude Code gained an option on August 27, 2026, in version 2.1.248. Such a session disregarded user, project and local settings files and would not accept `bypassPermissions`. One exception applied: a removed tool, including `WebFetch`, remained available if it was listed in `--tools`. The option was `--restricted`, also enabled through the environment:

```bash
export CLAUDE_CODE_RESTRICTED=1
```